A product marketer at a scheduling app has one welcome email and wants a whole series around it, including when each message goes out and what happens when people ignore one. The email-sequence skill fits that job. It is part of the Marketing plugin in Anthropic's knowledge-work-plugins GitHub repository, and it designs and drafts multi-email sequences with full copy, timing, branching logic, exit conditions and performance benchmarks. Its description says to use it when building onboarding, lead nurture, re-engagement, win-back or product launch flows, when a complete drip campaign with A/B test suggestions is needed, or when mapping a sequence end-to-end with a flow diagram. Her series is an onboarding flow, so it qualifies. The plugin's README gives these installation commands:

```bash
claude plugin marketplace add anthropics/knowledge-work-plugins
claude plugin install marketing@knowledge-work-plugins
```